A student has two projects: one starts through a package manager, and the other is a lone JavaScript file she launches by hand. She wants Claude to start each for her. In the Code tab of the Claude Desktop app, each entry in the `configurations` array of `.claude/launch.json` describes a preview server. For the first project, `runtimeExecutable` is a string naming the command, such as `npm`, `yarn`, or `node`, and `runtimeArgs` is a string array of its arguments:

```json
{ "name": "site", "runtimeExecutable": "npm", "runtimeArgs": ["run", "dev"] }
```

For the second, `program` is a string naming a script to run with `node`:

```json
{ "name": "demo", "program": "server.js" }
```

Arguments for that script go in `args`, a string array that is used only when `program` is set.